Each Monday a virologist sits with an AI chat and walks it through the same routine, one request after another. When he leaves for the lab, the work stops.

The Claude Academy course AI Fluency for Scientists (beta) names this limit: in a chat you direct every step, so the AI saves time only while you are there. Its section "Learn to work agentically" teaches the alternative. Working agentically means handing over a whole workflow, and the section pairs that with how to know whether you can trust the result. He would leave the section with two things: a tested skill that does part of his work the way he would, and an agent that reports on his field every week. The lessons take 2 to 7 minutes each, and most are hands-on exercises in Claude.